**Which audience should I ask GitHub for, and which permissions go at the top of the workflow, if the job authenticates to Claude without an API key?**

Request the audience `https://api.anthropic.com`, and grant these two permissions:

```yaml
permissions:
  id-token: write
  contents: read
```

GitHub issues an identity token only to jobs that request one, which is what `id-token: write` does. Workload Identity Federation (WIF) then exchanges that JSON Web Token (JWT) for an Anthropic access token. Fetch the JWT in a step that comes before your script:

```yaml
- name: Fetch GitHub OIDC token
  run: |
    curl -sS -H "Authorization: Bearer $ACTIONS_ID_TOKEN_REQUEST_TOKEN" \
      "$ACTIONS_ID_TOKEN_REQUEST_URL&audience=https://api.anthropic.com" \
      | jq -r .value > "$ANTHROPIC_IDENTITY_TOKEN_FILE"
```

The GitHub Actions runner supplies both `ACTIONS_ID_TOKEN_*` variables. You set `ANTHROPIC_IDENTITY_TOKEN_FILE` yourself in the job's `env`, for example to `/tmp/gha-jwt`.